Did Claude misread the dishwasher manual, or was the answer never in it? The developer of an appliance-help chatbot on the Claude API asks this about every failed eval case, and each time he digs through a folder to find the right PDF.

In the `/claude-api hillclimb` workflow, the eval runner can record the input document on the case itself. It adds an `attachments` key to that case's row in `results.jsonl`, the file with one line per case per rep:

```json
"attachments": [{"kind":"pdf","ref":"baseline/inputs/case_3.pdf","alt":"source doc"}]
```

Here `kind` is the artifact type, `ref` is its path relative to the flow root (the directory containing `baseline/`), and `alt` describes it. The full viewer renders the manual above the first user turn in its Transcripts tab, though files over about 2 MB stay as download links. With the lite report, he opens the referenced PDF directly.